**Advice column: "Will the exemption cover everything we run?"**

*We build on Claude Platform with three organizations. One is internal and has Legacy zero data retention (Legacy ZDR), one is internal without it, and one serves a reporting tool that our clients use. We're applying for Enterprise Frontier Safeguards (EFS). Will all three get Covered Models under Legacy ZDR?* (Platform engineer)

Only the first is a candidate. Covered Models are the models that require data retention, and the EFS application (EFS is in beta) also covers a data retention exemption that lets an organization use supported Covered Models under Legacy ZDR. The organization must have Legacy ZDR already, must be for internal use, and must not have HIPAA readiness turned on.

Your second organization gains nothing from it, since the exemption never switches Legacy ZDR on.

The third falls outside the exemption because people beyond your company use the product, which makes it **Customer use**. That holds even if clients can't prompt the model and get open-ended responses, the trait that defines a promptable offering. Separate routes exist for such products, and you should pick one before the Finish setup step, because you can't undo the **Customer use** setting yourself after the organization receives it there.

Two more points concern the first organization. An exemption that comes from this application leaves out Cyber Verification Program requests. And until the organization holds an exemption, it can use Covered Models only with data retention. If your team can't wait for the review, turn on 30-day retention for a workspace, knowing that Anthropic then retains its prompts and responses. Approval won't switch that setting back; you change it on the Console's Data retention page (https://platform.claude.com/data-controls/retention).